Real-Time AI Processing is a pattern in the AI Companion Integration guide of the partner-built Zoom plugin (anthropics/knowledge-work-plugins). It relies on RTMS, Zoom's SDK for live transcript streaming. For every `transcript` event, the handler passes `data.text` to the developer's own AI service, once for sentiment analysis and once for action-item extraction, and then updates a live dashboard with both results.

```javascript
rtmsClient.on('transcript', async (data) => {
  // Send to your AI service for analysis
  const sentiment = await analyzesentiment(data.text);
  const actionItems = await extractActionItems(data.text);
  
  // Update live dashboard
  updateDashboard({ sentiment, actionItems });
});
```